**Checklist for a viewer that never appears?**

*`ant beta:sessions connect` with `--web` printed a URL for my Claude Managed Agents session, but I got no viewer. What order do I try things in?*

Work through these on the machine that runs the `ant` CLI:

1. Within 2 minutes of the URL being printed, paste it into a browser's address bar.
2. If that fails, or the 2 minutes are gone, press Ctrl+C, rerun with `--no-browser` added, and paste the new URL.
3. If the new URL also fails, press Ctrl+C, drop `--web`, and use the terminal view.

On a machine with no browser, go straight to step 3, because the local server accepts no connections from other machines.